**What `tool_addition` and `tool_removal` need in order to work**

`tool_addition` and `tool_removal` are blocks that change which tools Claude has during a conversation. Using one in the Claude API takes two things: a system message appended to the conversation that contains the block, and the beta header for the case at hand. The `tools` array is left alone, which keeps existing thinking valid on models with preserved thinking, such as Claude Mythos 5.2. An MCP server or plugin that connects mid-conversation is handled the same way.